The science reference of Anthropic's `k12-lesson-differentiation` skill lists acceptable scaffolds for below-level students, and three of them work through prompts. Guiding or analysis questions sequence observation → connection → meaning, as in "What changed? What stayed the same? What do you think caused that?" Sentence supports frame a CER (claim, evidence, reasoning) response: "I claim ____. My evidence is ____. This supports my claim because ____." Prior knowledge activation reminds students of a concept they already figured out and asks how it might explain what they are seeing now.